**We've got uploading and downloading working against Claude from Ruby. What else is there for housekeeping, like seeing what's stored or removing things?**

The Anthropic Ruby SDK's `client.files` has three more methods for the Claude Files API besides `upload` and `download`. `client.files.list` lists files, and it supports `auto_paging_each` for moving through pages of results. `client.files.retrieve_metadata` fetches a file's metadata. `client.files.delete` removes a file.

That makes five methods in total: `upload`, `download`, `list`, `retrieve_metadata` and `delete`. Note the exact name of the metadata one, which is `retrieve_metadata`. All of them live on `client.files`, which is out of beta, so you use them without a beta header on SDK 1.64.0 or later.